The token bill for a meal-planning app jumped the week its developer let the assistant hand every request to a crowd of parallel helpers, including "what can I swap for buttermilk?"

That jump is the expected price of the pattern. In an orchestration mode built on the Claude API, the model fans substantive work out to parallel subagents by default. One request can start many subagent conversations, so the fan-out multiplies token usage.

The mode is meant to be reserved for work that justifies the cost. Because it is a session-level switch, the developer can leave it off for everyday cooking questions, where the orchestration tool is per-request opt-in, and turn it on for a job like planning a caterer's whole season. The switching uses mid-conversation system messages, available only on models and platforms that support them.